**Briefing: the Bitly plugin for Claude**

The Claude marketplace carries a listing for a Bitly plugin at claude.com/marketplace/plugins/bitly. A plugin of this kind gives Claude a set of named tools. The Bitly plugin's stated purpose is to let a person create, track and manage Bitly links and QR Codes from inside Claude, without switching contexts.

According to its listing, the plugin provides 27 tools, which span link creation, analytics, organizational management "and more." The listing goes on to call the plugin "the most complete link management solution available in any AI assistant." That description is the listing's own claim about the product.

Six of the named tools concern short links themselves:

- `create_short_link`
- `get_short_link_details`
- `update_short_link`
- `delete_short_link`
- `expand`
- `custom_backhalf`

The first four names follow a familiar pattern of creating, reading, changing and removing an item, here applied to a short link. The other two, `expand` and `custom_backhalf`, appear directly after them in the marketplace's list of tools. The listing gives each tool by name only, without parameters or a description of its behavior.

In summary, the Bitly plugin brings link and QR Code work into Claude, its listing puts the tool count at 27, and six of the named tools address short links.